**Does dictating to Claude mean giving up Caps Lock?**

*I'm new to Claude Desktop on Mac and want to try speaking my messages, but another app I rely on uses Caps Lock. Is that the only key allowed?*

Caps Lock is one of three choices. The voice shortcut, which starts dictation in the quick entry feature of Claude Desktop on Mac, can use Caps Lock, use a custom keyboard shortcut, or be disabled entirely. A custom shortcut suits your situation, since it keeps dictation available and leaves Caps Lock to your other app. Go to **Settings > Desktop app** (or **Settings > System**, under **This computer**, in the older Settings layout) and click the dropdown next to **Voice shortcut**. Voice dictation needs macOS 14 or later.